A scheduled task in the Claude tab of Claude Desktop on 3P can hold an approval to delete files in a folder, and by default that approval ends after 30 days. An administrator changes the period by setting a number of days in `mcpScheduledTaskApprovalLifetimeDays`, a key that requires Claude Desktop 2.7032.0 or later. A value of `0` removes the option from the prompt and makes the app disregard stored deletion approvals. Leaving the key unset while `mcpPersistentAlwaysAllowEnabled` is `false` has that same result.